**`claude-opus-5-6`, `claude-sonnet-5-6` and other 0.4.0 additions**

`claude-opus-5-6` and `claude-sonnet-5-6` are two model names that the Anthropic SDK for Rust added in version 0.4.0, released on 2026-12-21. The same API update brought the `schema_enforcement_failed` stop reason and thinking titles, the latter in beta. A Rust project looking for the SDK release that introduced these two models should look to 0.4.0.